**Managing API connectors through Zoom's Conference Room Connector API**

Creating an API connector in the Zoom Conference Room Connector API means calling `POST /crc/api_connectors`, the operation `CreateAPIConnector`. A GET on that same path returns the list of connectors and is named `GetListAPIConnectors`. Work on an individual connector happens at `/crc/api_connectors/{connectorId}`, where PATCH makes updates (`UpdateAPIConnector`), DELETE removes the connector (`DeleteAPIConnector`) and GET fetches it (`GetAPIConnector`). In the `crc.md` reference of the Zoom plugin for Claude, all five fall under the tag Api Connector.